**Q: Finance wants a number. What will Claude Mythos 5 run us per token, and is there a cheaper way to send requests?**

The base rates for Claude Mythos 5 are $10 per million input tokens and $50 per million output tokens (the unit is often written MTok). Sending requests through the Batch API cuts both sides by 50%, which works out to $5 for input and $25 for output per million tokens. As a worked example, a job with 2 million input tokens and 1 million output tokens costs $70 at base rates and $35 as a batch. Claude Mythos 5 is limited to organizations verified through Anthropic's verification programs.